**Q: My client setup only passes `timeout=30.0` and `max_retries=3`. Can I ignore the `httpx2` change in Anthropic Python SDK v1?**

Likely yes, with one exception. The v1 switch from `httpx` to its fork `httpx2` affects code that hands `httpx` objects to the SDK or inspects the ones it returns. Plain values like `timeout=30.0` and `max_retries=3` are neither, so that code probably needs no edit.

The exception is tooling that hooks `httpx` itself rather than your code: tracing or APM (application performance monitoring) instrumentation, and HTTP mocking libraries. Those tools keep working, but they silently stop seeing the SDK's requests until you point them at `httpx2`. Calling `httpx2.alias_httpx()` in your application before anything imports `httpx` fixes that.